**Building a Node.js application on `@clickhouse/client`**

When a user is building an application against the ClickHouse Node.js client, `@clickhouse/client`, and is doing things such as configuring the client or pinging, one skill in Claude's marketplace is intended for the job. Its stated aim is idiomatic application code written with that client. The skill ships in the ClickHouse Best Practices plugin under the name `clickhouse-js-node-coding`.